**Q: My understanding is that the insights from the learning-output-style plugin are about my own project, not generic programming lessons. Correct?**

That's right. The educational insights in Anthropic's learning-output-style plugin, which are short explanatory notes that Claude is instructed to give about implementation choices, favor codebase-specific details over general programming concepts. The plugin's README lists what they focus on: specific implementation choices for your codebase, patterns and conventions in your code, and trade-offs and design decisions. Each insight block holds 2-3 key educational points about the codebase or implementation under a `★ Insight` header.